**Q: We're adapting the Claude in Office Python bootstrap example for our company. I figured the `RULES` table takes readable group and user names like the ones it ships with, so I just type ours in?**

Not quite. The group and user names in `RULES`, the first-match access table in `config.py`, are placeholders. The README for this reference server in anthropics/financial-services says to replace them with your real Entra Object IDs, which are GUIDs. It also advises going a step further: `RULES` is held in memory, and you should swap it for your real source of truth, such as a database or a config service. The table determines which `skills` and `mcp_servers` the `/bootstrap` endpoint returns for each employee.